**The subagent hand-back call in Claude Code auto mode**

The hand-back call is a dedicated call through which a subagent reports back to its caller in Claude Code's auto mode. It was introduced in Claude Code 2.1.271 (September 14, 2026), and the safety classifier reviewed it. Before that change, the subagent's last message was reviewed after the fact; the hand-back call replaced that approach.